When an organization's committed capacity on the Claude API can't cover a request, that request runs at standard tier with best-effort availability. Two measures matter here: committed input tokens per minute and committed output tokens per minute. With enough room in them, Anthropic places the request in Priority Tier, where it is prioritized over all other traffic. This applies only to organizations with an existing commitment, because service tiers are legacy and commitments are no longer for sale.